**Q: What does a normal Zoom Cobrowse SDK session look like from start to finish?**

The cobrowse-sdk skill in the Zoom plugin, found in the partner-built section of Anthropic's knowledge-work-plugins GitHub repository, lays out the typical session lifecycle in five steps:

1. Initialize the SDK on the customer and agent pages.
2. Generate role-specific JWT tokens.
3. The customer starts a session and receives a PIN.
4. The agent joins using the PIN.
5. Session events track the connected, disconnected and end states.

The first two steps are setup. Steps three and four bring the two participants, customer and agent, into the same session, and the fifth covers how the session's state is followed. The skill presents this order as the typical flow.